**Caching is settled and the model, effort and thinking sweep is done. What's the procedure for the rest of my latency levers on the Claude API?**

Each remaining lever in the plan of a measured latency search gets one measurement. Work through them in the order of the workload's profile, and for each use the cheapest route that can see the change. The reference point is always the baseline, meaning your current setup with caching included once it has been kept. Don't compare a lever with the stack of changes kept so far, because then the order of testing would decide the verdicts. Changes are switched on together later, when combinations run on the best configurations.